The `/comp-analysis` skill in Anthropic's HR plugin opens its tips with "Location matters". It advises users always to specify a location when benchmarking pay. The reason it gives is that markets such as San Francisco, Austin and London are very different. Location also appears among the skill's key variables, where it stands for geographic pay adjustments.